`contact_center_flow:read:admin` is the Zoom classic OAuth scope described as "View all contact center flow information". The classic scopes reference of the Zoom plugin in anthropics/knowledge-work-plugins gives it seven associated APIs: List flows, Get a flow, Export a flow, List entry points, List flow's entry points, List the closures' flows and List the business hours' flows.